How do you confirm that a Claude feature works on Microsoft Foundry? Start by ruling out several that no Foundry deployment has, wherever it is hosted: the Admin API, Compliance API, Models API, Message Batches API, Advisor tool and Claude Managed Agents. The majority of features are supported, though some depend on whether the deployment is hosted on Azure or on Anthropic. Both answers, Foundry support and the hosting option, appear on each feature's page under **Availability**.